Two deckhands at a ferry operator took the same Claude course, but the crew app's training tab shows it for only one of them. Its developer suspects a bug in the import.

The Admin API lists only Claude Academy enrollments that count toward your organization, and whichever of these events came first decides where one counts:

- **Enrolling on Claude Academy** ties it to the organization or personal account that the member was signed in to then.
- **Bringing the course over from Skilljar**, the former course site, ties it to the organization or personal account that the member was signed in to when they first brought courses over. If any of those courses counts toward your organization, later arrivals from Skilljar can too.

A deckhand who enrolled under a personal account is correctly absent, unless they move the enrollment to the organization.